**Q: My MCP bridge listens only on 127.0.0.1, so nothing outside can reach it and I can skip auth, right?**

No. Binding to 127.0.0.1 is not an authentication boundary. Any local Model Context Protocol (MCP) component that listens on a port can be reached by other processes on the machine and, through your browser, by websites. That covers bridges to remote servers like yours, development tools, and locally hosted HTTP servers. Such components need real authentication and origin validation, which means checking where a request comes from. They also need to be updated promptly when security advisories are published.